# Fan-out and fan-in: the Zoom plugin's example AI pipeline

The partner-built Zoom plugin in Anthropic's knowledge-work-plugins repository is a Claude plugin for planning, building and debugging Zoom integrations. Its AI Integration use-case guide includes an example architecture for applying AI to a live meeting. The design starts from one connection, spreads into three parallel branches, and then narrows again to one destination.

**One origin.** All data enters through a single RTMS WebSocket connection. RTMS stands for real-time media streams, the means of real-time access to a Zoom meeting's media. The connection divides into three streams: audio, video and transcript.

**Three processors.** Each stream has a dedicated stage. Audio passes to speech-to-text, the conversion of spoken words into written ones, and the example names Deepgram for this job. Video passes to face/OCR detection, where OCR (optical character recognition) means reading text from images. The example attaches no vendor name to this stage. The transcript stream passes to an NLP (natural language processing) pipeline, labeled OpenAI GPT.

**One aggregator.** The three branches rejoin at a component called the Results Aggregator. It receives the output of the speech-to-text, face/OCR detection and NLP stages, and it collects three kinds of result: transcripts, sentiment and action items. From the aggregator, the combined results move to the final stage, which is storage or a dashboard.

In this example the processors do not connect to one another, and none of them connects directly to storage or the dashboard. Every result reaches the final stage by way of the Results Aggregator.